A script that runs a Claude Code plugin command from the shell can read the result from the exit status. Getting `0` back from any `claude plugin` subcommand means the command succeeded, and getting `1` means it failed. An exit status of `2` for an unexpected error is what `claude plugin validate` adds. The other subcommand with extra codes is `claude plugin eval`, which defines its own additional ones.